Can a reviewer tell which instructions and tools shaped a Claude Code session on a user's machine? Only in part. `CLAUDE.md` and similar project instruction files are readable, mixed in as regular user-role content, and skill text is readable if the client sent it as message content, although it looks like any other user text. The model's thinking blocks, the definitions of its tools, and the MCP server setup are not included at all. These limits apply to the local session transcript that Claude Enterprise organizations fetch from the Claude Compliance API.